Effort caps in Claude Code v2.1.267 and later move in one direction only: down. Suppose server-managed settings allow a higher level than a `managed-settings.json` file on the machine; the file's smaller cap wins although the file ranks lower, since the strictest value among admin sources is used. A developer may tighten it further through personal settings or the `--settings` option, but neither a developer nor another source can lift it. The setting governed by this rule is `maxEffortLevel`.